A generative AI system may summarize a dense report in seconds and then confidently cite a reference that doesn't exist. Someone who wants to understand why, and who can spend roughly 3.5 hours on it, can take the Claude Academy course that explains next-token prediction, knowledge, working memory, steerability and context limits. It has a single quiz, it builds an accurate picture of the abilities and limits of large language models, and its title is "AI capabilities and limitations".